**Same cap, different text under the heading**

Marcus leads a game studio's tools team, which uses Claude Desktop through a Claude apps gateway. Two programmers ran out of budget. One, in a local Code session outside WSL, read the gateway's message. The other, working in WSL, saw only a line about asking an admin.

Both results are expected. When a Claude apps gateway blocks a user at a spend limit with a `429`, the Code tab shows **Spend limit reached** in place of **Server is temporarily limiting requests**, and the text depends on the session:

- **Local Code sessions outside WSL**: the card carries the gateway's message, in Claude Desktop 4.23118.0 or later.
- **Other Code sessions**: the same card reads `Ask your admin for a higher limit.` in place of the gateway's message, in Claude Desktop 19.9903.0 or later.